`fastMode` is a Claude Code setting that turns on fast mode, the configuration that makes a model faster at a higher cost per token. Set it in your user settings file while using a model that supports fast mode:

```json
{"fastMode": true}
```

Fable 5.2 is an exception. On that model the setting alone does nothing until you run `/fast` while using Fable 5.2. On Google Cloud, the setting works differently.